**Sorting Claude Platform links by hostname: a short exercise**

A developer tidying browser bookmarks decides to file five links about Claude Platform (the Claude API, its SDKs and its tools) by the site that serves them. The result shows where each resource lives.

| Host | Link | What it holds |
|---|---|---|
| github.com | https://github.com/anthropics/claude-quickstarts | Quickstarts: deployable applications built with the Claude API |
| academy.claude.com | https://academy.claude.com/courses | Courses: step-by-step lessons on building with Claude |
| platform.claude.com | https://platform.claude.com/cookbook | Claude Cookbook: replicable code samples and implementations |
| platform.claude.com | https://platform.claude.com/llms.txt | A documentation index optimized for large language models (LLMs) |
| platform.claude.com | https://platform.claude.com/docs/en/about-claude/glossary | Glossary: key terms and concepts |

Two folders end up with a single bookmark each. Among Anthropic's five learning resources, the Quickstarts and the Courses are the ones hosted away from platform.claude.com. The Quickstarts are a GitHub repository named `claude-quickstarts` under the `anthropics` account, and the Courses are on the academy subdomain of claude.com.

The Cookbook needs care during sorting. It consists of code, as the Quickstarts do, so it is tempting to put it in the GitHub folder. Its address, however, is the `/cookbook` path on platform.claude.com.

Within the platform.claude.com folder, path depth varies. The llms.txt index sits directly at the root of the site, with no `/docs/en/` in front of it, while the Glossary is nested under `/docs/en/about-claude/`.